**Q: I keep hearing "significant deficiency" and "material weakness" in SOX meetings. Are they two names for the same thing?**

They are separate levels of severity. The audit-support skill in Anthropic's finance plugin defines a significant deficiency as a deficiency, or a combination of deficiencies, that is less severe than a material weakness yet important enough to merit attention by those charged with governance. The definition covers a single control problem as well as several problems taken together. A material weakness is the more severe category, in which there is a reasonable possibility that a material misstatement of the financial statements will not be prevented or detected on a timely basis. The skill also cautions that "significance" and "materiality" are context-specific concepts that auditors ultimately assess.